**Which duration a Managed Agents session's runtime cost is priced on**

Runtime cost for a session in the Claude Managed Agents beta is priced on the total seconds in which one or more of the session's threads were in running status. If several threads run concurrently, their overlapping time counts only once. The similarly named `stats.active_seconds` works differently, because it adds together the active time of each individual thread. The duration used for pricing is the optional `active_seconds` number on the Sessions API usage object, `BetaManagedAgentsSessionUsage`.